**A pairing session: slow exports in TypeScript and Ruby**

Priya maintains a Ruby service in which `claude-opus-5-6` triggers an export job that runs for minutes. Tomás is rebuilding it with the TypeScript SDK for the Claude API.

**Tomás:** How does your version avoid blocking on the export?

**Priya:** It uses async tools on the Messages API. I answer the call straight away with `status: "running"` on the `tool_result` and send the outcome when the job ends. I also list the wait tool, which the model calls when it has nothing left to do or say.

```ruby
{type: "wait_20261101", name: "wait", max_wait_seconds: 600}
```

**Tomás:** Is there a class for that in TypeScript?

**Priya:** You write a plain object there as well, inside an `Anthropic.ToolUnion[]`:

```typescript
const tools: Anthropic.ToolUnion[] = [
  { type: "wait_20261101", name: "wait", max_wait_seconds: 600 },
];
```

The status is the same string as in Ruby. Your block's type is `Anthropic.ToolResultBlockParam`.

**Tomás:** We plan to turn on server-side `fallbacks` next quarter. Does that clash?

**Priya:** A beta feature can be combined with async tools. You switch to `client.beta.messages.create` and send the header of that feature. Async tools ask for neither the beta call nor a header, so leave both out until then. Read the rule for fallback models first.

**Tomás:** How large is that switch?

**Priya:** The call and four renames: `Anthropic.Beta.BetaToolUnion`, `Anthropic.Beta.BetaMessageParam`, `Anthropic.Beta.BetaToolResultBlockParam` and `Anthropic.Beta.BetaContentBlock`. The TypeScript beta types already have `status` and the wait tool.